**What messages actually go over the wire when an MCP client reads a resource?**

Two messages make up the exchange in MCP (Model Context Protocol). First, the MCP client sends a `ReadResourceRequest` to the MCP server. The server then answers with a `ReadResourceResult`, which contains the resource data. A resource here means data that the server exposes for direct inclusion in prompts, such as a document's text or a list of document names.

Once the `ReadResourceResult` arrives, your application code has the data and can put it directly into prompts for a model like Claude. The model does not need to make a tool call to get at that content, because your code fetched it through the client.